**Q: What's the minimal Claude Code config for sandbox on, prompts off? And where does it go if we push it org-wide?**

You need two keys in the `sandbox` block. `enabled` turns on the Bash sandbox, and `autoAllowBashIfSandboxed` lets most sandboxed commands run without a permission prompt. Both default to `false` (the second since v2.1.324).

```json
{
  "sandbox": {
    "enabled": true,
    "autoAllowBashIfSandboxed": true
  }
}
```

For an organization-wide rollout through managed settings, placement matters. To set `autoAllowBashIfSandboxed` to `true` there, add it to the `sandbox` block of your highest-ranked managed source. Commands that can't run in the sandbox still go through the regular permission flow.